Priya, an organization owner at a transit agency, wants to move a ninth engineer onto the same level of Claude access as the other eight. The tier was allocated eight seats, and she is hoping she can squeeze in one extra person for a few weeks until the numbers are sorted out.

Claude for Government doesn't allow that. An organization cannot assign more users to a seat tier than the tier's **Limit** allows, and **Limit** is the number of seats allocated for the tier. With **Assigned** at eight and **Limit** at eight on the **Seats** page, the tier is full, and the ninth engineer can't be placed on it until there is room.

Self-managed tiers are the exception. A self-managed tier, which is created or edited on the Tiers page, has no **Limit** unless one is set for it.